A freight-quoting agent fails over from `claude-opus-5-5` to `claude-fable-5-1` when its primary is unavailable. After a failover, some earlier reasoning might go unused, and the on-call engineer begins hunting for an accidental edit to the chat history.

First identify which check fired. Under preserved thinking on the Claude API, each `thinking` block's `signature` records the model that produced it, and replayed blocks meet two checks. The model check asks whether the current model reads blocks from the producing model. The prefix check asks whether the preceding conversation is unchanged. The `model` field is outside the compared prefix, so switching alone never fails the prefix check; it triggers the model check, reported as `model_binding_mismatch`. As of 2026-09-03, a switch did not fail the request in either `"error"` or `"drop_block"` mode of `prefix_mismatch_behavior`: a block the current model could not read was dropped, not rejected.